Citations, the feature that makes Claude return the passages supporting its claims about a document, is available through the Messages API for all models on seven platforms. These are the Claude API, Amazon Bedrock, Amazon Bedrock (bedrock-runtime), Claude Platform on AWS, Claude Models on Google Cloud (Anthropic managed), Claude Models on Google Cloud (Google managed) and Microsoft Foundry.